**Activity logging and import/export in the Canopy build plan**

Canopy's build plan, in Anthropic's archived riv2025-long-horizon-coding-agent-demo repository, specifies activity logging that tracks all changes to issues in the JIRA-like app. Activity appears in the issue detail activity tab and in a feed on the dashboard, and it stays local with no external logging. For data portability, the plan lists JSON export of one project or of all data, project import from JSON, import from CSV in a basic format, and an option to clear all data.